The region setting on the beta SDK client for Claude Platform on AWS serves two purposes: signing requests with AWS Signature Version 4 (SigV4) and building the base URL. It has no default value. A client such as Python's `AnthropicAWS` or TypeScript's `AnthropicAws` fails with an error when it needs a region and cannot find one. One configuration is exempt: an API key combined with a base URL in the `ANTHROPIC_AWS_BASE_URL` environment variable requires no region.